An infrastructure template at a drone-survey reporting company hardcodes one Amazon S3 bucket name. After that bucket is accidentally destroyed, the quickest repair looks like rerunning the template so that an identical name reappears.

Hold off on that rerun if the bucket was customer-owned storage for Enterprise Frontier Safeguards (EFS), the beta feature on Claude Platform, and a workspace has used it. Such a bucket must not be created again under the same name while its storage destination is listed. The storage destination is the bucket's entry under **Storage destinations** on the Data retention page of the Claude Console, visible with **Organization** selected at the top.

The developer should look there first. If the entry is still present, the correct move is to pick a different name and set up a new bucket as the replacement.